**Aren't "Admin access needed" and "You have view-only access here" the same permissions error? Either way I can't link our cloud account.**

They're different messages in Anthropic's Verification Portal, with different remedies.

For "Admin access needed", confirm that you're signed in to the organization you want to link from, and open the portal in the right one if you aren't. If you're in the right organization and have a role that can link accounts, click **Try again**. Without that role, ask someone who has it.

For "You have view-only access here", ask an admin of all the organizations linked to yours in the portal to link the account, or contact Anthropic support. Don't switch organizations to get a **Link account** button, because you can't move the link afterward.